**`reftable` clones under the git proxy**

`reftable` is a git ref format to avoid for a pre-warmed clone (one you supply in advance) when a Claude Code self-hosted runner uses `--use-anthropic-git-proxy`. The runner sanitizes `.git/` before each session, keeping `.git/refs/` and removing the `.git/reftable/` directory. A clone stored in `reftable` format loses its refs as a result. Build the clone in git's `files` ref format instead. Self-hosted environments, which run cloud sessions on runners in your network, are in public beta on Team and Enterprise plans.